Whether a custom tool's input arrives piece by piece can be decided per tool in the Claude beta Messages API. With no value or null, beta headers determine what happens. Turning the option off stops streaming for that one tool, and this holds even with the fine-grained-tool-streaming beta active. Turning it on sends parameters as they are generated, with types inferred along the way instead of the whole JSON being buffered. The field that controls this is `eager_input_streaming`.

```json
{
  "name": "lookup_order",
  "input_schema": {"type": "object"},
  "eager_input_streaming": false
}
```